**Bounding repeated tool calls during sampling**

A model given tools in an MCP completion request can call one, read the result and ask for another, returning `stopReason: "toolUse"` each round. Capping the number of rounds is a responsibility that client and server share. The Model Context Protocol lists this among the extra security considerations for tool-enabled Sampling, saying both parties SHOULD put iteration limits on tool loops. Version `2026-07-28` deprecated Sampling, and existing implementations SHOULD migrate to direct integration with LLM provider APIs.